**Q: I've got 40 resumes and never wrote down any scoring criteria. Can't Claude just read them and give me the five strongest?**

The hiring-screener skill in Anthropic's small-business plugin counts that as a failure mode. Without a rubric, meaning a set of scoring criteria from the job post, scoring runs on impressions. The skill's view is that impressions are where bias lives, and that nothing exists to show you or a candidate who asks why. When the rubric is missing, the skill tells Claude to say so before reading any resumes and to offer to build one. Its example wording is: "Before I read any of these — there's no scoring rubric from the job post. Ten minutes to build one and every score afterward is defensible. Want to do that now?"